A colleague asks whether the old tunnel to the team's internal wiki server was ever retired. The Claude Console can answer that, because it keeps archived MCP tunnels in its list. An MCP tunnel (research preview on Claude Platform) carries traffic to MCP servers in your private network. Once archived, it accepts no connections, and that state is permanent. To confirm the wiki tunnel's fate, open the MCP tunnels page in the workspace that held it and set the list filter to **Archived** or **All**.